To find which assets have inventory discrepancies in a TRES Finance export, the tres-report-analyzer skill for Claude Code looks for a value other than zero in either the Check (T) or the Check ($) column. Its playbook asks Claude for a pass-versus-fail count of assets and the three worst offenders, ranked by the absolute size of the check. This is the analysis for the Ledger Reconciliation report's Inventory Reconciliation tab, a tab whose layout the Cost Basis Roll Forward report repeats.